# Review Questions for a Zoom Cobrowse Integration

These questions help a reviewer check a Zoom Cobrowse build against the "Two Roles Pattern" guide, which belongs to the cobrowse-sdk skill of the partner-built Zoom plugin in Anthropic's knowledge-work-plugins repository.

**Are the role values assigned correctly?** Cobrowse has two roles. The customer session is `role_type=1`, while the agent session is `role_type=2`.

**Where does the agent's PIN come from?** It should be the value delivered by the customer SDK event `session.on("pincode_updated", ...)`. If a user-facing flow depends on a placeholder or provisional PIN taken from a backend record made before the session started, it goes against the guide's warning.

**How many PINs does the interface show?** One, with a clear label such as "Support PIN." The guide asks that this always be the case and that agent links reuse the very value on display.

**Does the backend follow the recommended endpoint split?** The guide suggests four routes, each with its own job:

- `POST /api/customer/start` handles the customer side by creating the session, the customer token and the PIN.
- `POST /api/agent/connect` serves the agent side, issuing the agent token along with validating the PIN.
- `POST /api/session/revoke` brings the session to an end.
- `GET /api/session/list` exists for operational visibility.

The start route creating a PIN does not change the answer to the second question. For handing a PIN to agents, the value from `pincode_updated` is the one to use.